**Preparing Python to render PDFs and call Claude**

To turn PDF pages into images and send requests to Claude from Python, the code needs a PDF library and an API client. In the Claude Cookbook's Haiku sub-agent recipe, the PDF library is installed as `PyMuPDF` but imported with `import fitz`, so the package name and the module name differ. Requests go through a client made with `client = Anthropic()` after `from anthropic import Anthropic`. One line installs those two packages together with IPython and matplotlib:

```python
%pip install anthropic IPython PyMuPDF matplotlib
```